**iq_account:read:admin**

`iq_account:read:admin` is a classic Zoom OAuth scope in the Zoom IQ group, described as "View all account settings information". The scopes reference in the Zoom plugin, a partner-built plugin in Anthropic's anthropics/knowledge-work-plugins repository, shows two entries under it. They are versions of one API: Get indicators settings and Get indicators settings [Deprecated].